The `webhook-id` header on a Claude Managed Agents (beta) webhook delivery holds the same value as the payload's top-level `event.id`. That value is unique to an event rather than to a delivery, so all attempts at delivering one event repeat it. Since an endpoint may be sent the same event more than once, use this ID as the deduplication key: an ID you have already received marks a retry, which you can discard.